**No special rendering by key name**

Because nothing is rendered specially on account of its key name, misconceptions are registered as a `table` under `shared.misconceptions`, look-fors as a `list` under `shared.look_fors`, and `shared.vocabulary` as whatever block should appear. Practice problems get individual keys, `shared.p1` through `pN`, with `student` prompt text and optional `teacher` notes and `stimulus` blocks. The closing item cannot repeat any of them:

```
{student: <prompt — a fresh item, never a duplicate of a practice
problem>, teacher: <collection note>}
```

That shape is `shared.exit_ticket`, in the math `lesson.json` mapping of Anthropic's `k12-lesson-plan-creation` skill.